Before bringing the studio's own encryption key to Claude Platform, the developer of a music-lesson scheduling assistant wants a quick test for which workspaces qualify.

The feature is customer-managed encryption keys (CMEK), and exactly two workspace configurations accept a key. One is **Standard data retention**, which keeps data for 30 days. The other is Enterprise Frontier Safeguards (EFS), a beta form of zero data retention in which the workspace's Sealed Safety Data is written to storage the customer owns. A workspace on legacy zero data retention (Legacy ZDR) doesn't qualify, because CMEK encrypts stored data and Anthropic stores no prompts or responses there.

The developer checks each workspace against those two configurations and picks with care. After a key is attached, data retention can't be turned off for that workspace, and returning to non-retention means creating a new workspace and moving traffic to it.